`resources[]` on a Claude Managed Agents session turns a listed memory store (public beta, a workspace-scoped collection of text documents that persists across sessions) into a directory mounted in the container. The agent reads and writes that directory with its ordinary file tools, and a note in the system prompt tells it the mount exists. In Python:

```python
session = client.beta.sessions.create(
    agent=agent.id,
    environment_id=environment.id,
    resources=[
        {
            "type": "memory_store",
            "memory_store_id": store.id,
            "access": "read_write",
        }
    ],
)
```